Claude, which Attention used in its Haiku, Sonnet and Opus models, consistently outperformed alternatives at understanding intent in sales calls, according to Anthropic's Attention case study. The case study's example of subtext is that a prospect saying "we're evaluating options" means something different from one saying "we're not in a position to move forward this quarter." It also credits Claude with following complex system prompts precisely, which let Attention's engineers support a wide variety of sales tasks without building a separate pipeline for each.